**Get Bundle Plugins and Update Bundle Plugins (Claude Tag)**

Get Bundle Plugins and Update Bundle Plugins share one path in the Claude Tag beta organization API. The first returns the identifiers of the Plugins a Bundle holds, and the second replaces them.

```
GET  /v1/organizations/claude_tag/bundles/{bundle_id}/plugins
POST /v1/organizations/claude_tag/bundles/{bundle_id}/plugins
```

In the update, `plugin_ids` replaces the whole list. Null or an empty list clears it, and leaving `plugin_ids` out changes nothing. Each Plugin the update adds must be available to the organization, while a Plugin the Bundle already holds can always be kept.